"Building Effective Human Agent Teams (Beta)" on Claude Academy names four principles of healthy human-agent teams, which are teams where people and AI agents work together. The principles are:

1. Clear roles
2. A written north star
3. Gradual release
4. The right information access

Being able to apply all four is one of the course's learning outcomes, so learners are expected to put them to use by the time they finish.